A support lead at a furniture retailer has thousands of customer comments piling up and wants to ask questions about them in a conversation with Claude instead of scrolling through spreadsheets. The Claude marketplace lists a plugin for this kind of work: Unwrap, found at claude.com/marketplace/plugins/unwrap. Its one-line description reads "Search and analyze customer feedback," and its longer description opens with "Search and analyze your customer feedback with Unwrap." To get it, the support lead opens that listing page and selects the "Add to Claude" link, which opens in a new tab. The same page names the tools that the plugin includes, so she can read through them before adding it.